Sending an API key and an authentication token side by side used to happen automatically. A client from the Anthropic C# SDK v12, Go SDK v1 or Java SDK v2 that held both values put each one in a separate header. The two kinds of credential now use the same header, so a client has room for only one of them. That change belongs to Claude API version `2026-10-21` and the SDK releases that use it.